Two things about a recurring agent can reach your server as webhooks in Claude Managed Agents (beta): changes in the scheduled deployment's lifecycle, and how each scheduled run turned out. The first kind is listed under Deployment events and the second under Deployment run events. To load the run record behind an outcome, call `GET /v1/deployment_runs/{deployment_run_id}`. The ID for that path comes from the `deployment_run` event, in `data.id`.